The quality engineer can't find the problem-solving report form that his customer requires, and setup is waiting. A colleague suggests using any standard-looking version of the form, since they all seem alike.

The Claude for Manufacturing plugin rules that shortcut out. Step 9 of its `onboarding` skill collects one real example of each of the five controlled documents and derives the template structure from that example. Its instruction is "Never derive from a generic version," and the reasoning is that a customer-required 8D has a contractual shape, so a plausible substitute is worse than an admitted gap. The engineer's options are to supply a real 8D or to defer. Setup in this skill never blocks: a deferred group goes on the gaps list with the skills it limits named, and the run completes.